At a weather-data consultancy, analysts may browse the places where agents run, while only the infrastructure team may add, change or retire them. The developer writing both IAM policies needs to know where to draw the line. On Claude Platform on AWS, Claude Managed Agents environments have one IAM action per operation, each prefixed with `aws-external-anthropic:`.

```text
POST   /v1/environments               CreateEnvironment
GET    /v1/environments               ListEnvironments
GET    /v1/environments/{id}          GetEnvironment
POST   /v1/environments/{id}          UpdateEnvironment
POST   /v1/environments/{id}/archive  ArchiveEnvironment
DELETE /v1/environments/{id}          DeleteEnvironment
```

The analysts' role gets `ListEnvironments` and `GetEnvironment`. The infrastructure role adds the other four. Archiving and deleting are separate actions, so a policy can allow one without the other, and neither comes with `UpdateEnvironment`. Every environment route shows up in CloudTrail as a Data event.